Engineering and security teams that want applications, infrastructure, agents and models monitored in one place are the users named in a Claude Marketplace listing for an observability and security platform that calls itself autonomous. The platform is Datadog, and the wording appears on the Marketplace page for Datadog Agent Observability. By that account, agents and models are watched in the same place as the applications and infrastructure.